**What the Claude for Government Analytics API reveals about members**

The Analytics API in Claude for Government (beta) can report token usage and estimated cost for each member of an organization, and it identifies the member by name and email address. Its output stops at those figures and identifiers. Conversation content is not returned, files are not returned, and nothing that users type into Claude appears in a response.